**Menu, dialog and view contexts in Claude Code keybindings**

These `context` values in `~/.claude/keybindings.json` scope Claude Code shortcuts to one part of the interface:

- `Settings`: settings menu
- `Tabs`: tab navigation
- `Help`: help menu
- `ThemePicker`: theme picker dialog
- `Attachments`: image attachment navigation in select dialogs
- `Footer`: tasks, teams, diff and artifacts indicators
- `MessageSelector`: rewind and summarize dialog
- `DiffDialog`: diff viewer
- `DiffPanel`: open diff panel
- `ModelPicker`: model picker effort level
- `EffortSlider`: slider opened by `/effort`
- `Select`: generic select/list components
- `Plugin`: plugin dialog
- `Agents`: agent view (`claude agents`)
- `Scroll`: conversation scrolling and text selection in fullscreen mode